**Q: Where do I set up Claude Code to run on our own infrastructure?**

Go to admin settings and open **Manage self-hosted environments**. That is the entry point for setting up self-hosted environments, the Claude Code feature that runs sessions on infrastructure your organization owns and inside your network instead of on Anthropic's infrastructure. A few conditions applied when Anthropic announced the public beta on Aug 6, 2026: the feature was available on Team and Enterprise plans, it was off by default, and it was not available to organizations using zero data retention. Anthropic also notes that self-hosting needs a team to own setup and upkeep.